**Choosing a language for a Managed Agents chat front end. Does the SDK choice change how much live-preview code we write?**

It does. The Python, TypeScript and Go SDKs include an accumulator helper for Claude Managed Agents live previews. It implements accumulate-and-reconcile, the pattern of buffering incremental text and then swapping in the final message.

With any other SDK you write the pattern yourself against the generated event types:

1. On `event_start`, create an empty entry for the announced `id`.
2. On `event_delta`, append `delta.content.text` under `(event_id, delta.index)`.
3. On the buffered `agent.message`, match by `id`, drop the preview and render the message.
4. On `span.model_request_end`, close whatever is still unreconciled.

Helper or manual, run one accumulator instance per stream connection.